**Q: I'd love for my users to type something like "@report.pdf" in chat and have Claude just know what's in that file. My docs sit behind an MCP server. What happens between the mention and Claude's answer?**

Your application does the fetching, using Model Context Protocol (MCP) resources, which are data that a server exposes for direct use in prompts. The flow has three parts:

1. The user references a document by typing "@report.pdf".
2. Your application uses its MCP client to fetch that resource from the MCP server, for example at the URI `docs://documents/report.pdf`.
3. Your application includes the returned contents directly in the prompt it sends to Claude.

Claude sees the document's text together with the user's question, so it needs no tool call to get at the file.